Memory for Claude Managed Agents is built for enterprise deployments, according to Anthropic. Three features support that use. Scoped permissions set what access agents have to stored memory, audit logs track the changes made to it, and full programmatic control lets developers manage memories through the API.